A student teacher drafts two questions. In the first, several options begin "No, because…" and only one gives a sound reason. In the second, her key is given to the tenth while another option is the same value rounded to a whole number. Her mentor says both could be challenged.

Anthropic's k12-check-for-understanding skill lists both patterns as sources of a second defensible answer. When choices are whole statements, several can carry the correct verdict and differ only in justification. According to the skill, that design works only when the stem, the question text, asks to be judged on the reasoning.

On precision, the skill says a choice correct to the nearest whole unit is defensible against a key correct to the tenth unless the stem fixes the precision. In both questions, the stem has to state what is being judged.